Rafael, a release engineer, has Claude pause several minutes before checking a deployment. Those waits used to be refused. Now they run, but his logging script records almost nothing from them.

Both effects come from Claude Code 2.1.349. It changed commands with a long `sleep` to run instead of being blocked, now on every provider. Such a command moves to the background at its timeout, or when you send a message. Rafael's script is a `PostToolUse` hook, which runs after a tool call, and these hooks get little or no output from a command with `sleep` that moves to the background. One setting avoids the lost output:

```
CLAUDE_CODE_DISABLE_BACKGROUND_TASKS=1
```

The cost is broad, because it turns off all background tasks, including ones unrelated to `sleep`.